**What personalization can and cannot bring back**

A novelist has done everything suggested since her favorite Claude model was retired. She wrote careful instructions, supplied her drafts as background, and let the new model draw on earlier chats. The replies are closer to what she likes, yet the collaborator still doesn't feel the same, and she suspects she set something up wrongly.

She may have made no mistake. Anthropic states that its strategies for adapting to Claude model transitions, such as memory, past-chat search, and projects with custom instructions and context, aren't perfect. They can only go so far toward preserving or replicating the unique experience of interacting with a particular model, an experience Anthropic recognizes is intrinsically important to many users.

She can keep refining tone and length through those tools, and she can also explore what the newer model adds, such as the improved brainstorming newer models often offer.